# Using Git for Windows' `ssh.exe` with Claude Desktop

Git for Windows' `ssh.exe`, or a different OpenSSH at version 8.5 or newer under Program Files, became an accepted SSH client on Windows in Claude Desktop v3.6556.1 (2026-10-22). Two settings must come from device management or from the bootstrap server it names. One is `sshTransport` with the value `system-openssh`. The other is the path to the client, held in the key `sshClientPath`, which was in beta in that release.